**Q: DestVI is trained. Where are the per-spot cell type fractions?**

They come from `get_proportions()` on the trained model. DestVI is the scvi-tools deconvolution method, and `spatial_model.get_proportions()` returns the cell type proportions at each spot. The scvi-tools skill in Anthropic's bio-research plugin stores them in `adata_spatial.obs`, in one `prop_{cell type}` column per type, and plots them with squidpy's `sq.pl.spatial_scatter`:

```python
proportions = spatial_model.get_proportions()

for ct in adata_sc.obs['cell_type'].unique():
    adata_spatial.obs[f'prop_{ct}'] = proportions[ct]

sq.pl.spatial_scatter(
    adata_spatial,
    color=[f'prop_{ct}' for ct in adata_sc.obs['cell_type'].unique()[:6]],
    ncols=3
)
```

The cell type names are taken from the single-cell reference, `adata_sc`. The example plot shows the first six cell types, with `ncols=3`.